Port 9464 is the default port of the Prometheus metrics endpoint on a self-hosted Claude Managed Agents server. The endpoint is off by default and asks for no credential, so its exposure depends on where it listens. With this environment variable and no address set, it binds `localhost:9464`, reachable from the same machine only:

```
OTEL_METRICS_EXPORTER=prometheus
```

Turned on through the server Helm chart, it listens on port 9464 of every server pod, and anything with a route to a pod's address can reach it unless a NetworkPolicy blocks that traffic.